**I want to make my own little test set for Claude. What goes into each test item?**

Two parts. In the personal benchmark taught in Claude Academy's beta course "AI Fluency for Scientists," every item pairs an input with a statement of what good looks like. The second part is the passing criteria: it says what an answer needs in order to pass. The input is the actual material Claude works on, and it has to be written out in full. If the task concerns a paragraph from one of your drafts, for instance, the item contains the whole paragraph as text, not a label such as "a paragraph from my draft."